**Q: We deploy several times a day, which restarts our Rust worker. What should it keep so it can pick up a Claude Message Batch afterwards?**

Keep the batch's id, and save it as soon as the batch is created. A Message Batch, which is a group of Claude API requests submitted together, can take up to 24 hours, so it may well outlast your worker process.

```rust
let batches = client.messages().batches();
let mut batch = batches.create(requests).await?;
println!("Created {}", batch.id); // store this value
```

Every later operation in the Anthropic Rust SDK takes that id. `batches.retrieve(&batch.id)` fetches the current state, `batches.results(&batch.id)` reads the output, and `batches.cancel(&batch.id)` cancels the batch. Write `batch.id` to storage that survives a restart before you begin waiting.